**`ant auth login --scope org:admin`**

The command `ant auth login --scope org:admin` is one of two ways to obtain an OAuth access token with the `org:admin` scope for the Claude API's List Federation Issuers endpoint (`GET /v1/organizations/federation_issuers`). The other way is a workload identity federation (WIF) rule. A token from either route meets the endpoint's requirement, while an Admin API key does not.

```bash
ant auth login --scope org:admin
```